No beta client path is needed for the memory tool in the Anthropic C# SDK. A program calling the Claude API keeps the standard `client.Messages.*` methods and the non-beta namespace, `Anthropic.Models.Messages`. It then declares the tool by creating the tool definition, placing it inside a `ToolUnion`, and listing the result under `Tools`. The definition class carries the suffix 20250818, so the complete declaration is `Tools = [new ToolUnion(new MemoryTool20250818())]`.